**"Never trust a conversation ID"**

"Never trust a conversation ID" is a warning in the setup tips of the Chat SDK × Claude Managed Agents quickstart (anthropics/claude-quickstarts). In that app the conversation ID is a Managed Agents session ID, and the browser is the one sending it. The value ends up as an API path parameter. The danger is that the server's Anthropic credentials can see every session in the workspace, including sessions that belong to other agents, so the ID has to be checked before it is used.